Cody Pro is a plan of Cody, the AI coding assistant that Sourcegraph introduced in 2023. Sourcegraph made the Claude 3 model family (Haiku, Sonnet and Opus) accessible on every Cody plan in 2024. In the month following the launch, Sourcegraph saw roughly 55 percent of Cody Pro users switch their default model to the new Claude 3 models, according to Anthropic's case study.